An administrator at an insurance claims platform saves investigation results with a Windows PowerShell 5.1 script. The JSON looks perfect in an editor, yet Anthropic acts as though nobody replied.

The likely cause is an invisible marker at the start of the file. Windows PowerShell 5.1 adds a byte order mark, and in Enterprise Frontier Safeguards (beta) on Claude Platform that makes a response file invalid. Anthropic treats it as no response to the Safety Case, its request to investigate a set of messages.

A response file must meet these format conditions:

- plain JSON, at most 256 kB
- no byte order mark
- no key appearing twice
- the bucket's default encryption

The fix is to write the JSON without the byte order mark, check the other three conditions, and upload the corrected file to the same path.